A student taking over a clinic case learns from the handoff memo what is due and how recent contact with the client has gone. In the legal-clinic plugin from Anthropic's claude-for-legal repository, the `/semester-handoff` skill draws those two memo sections from sibling skills. The communications history summary is fed by `/client-comms-log`, and the section listing pending deadlines is fed by `/deadlines`.